# Briefing for Engineering Leaders: Coding Agents in the December 2025 Survey

**Subject.** What Anthropic's article "How enterprises are building AI agents in 2026" (December 9, 2025) says about software development. The article summarizes the 2026 State of AI Agents Report, a survey of over 500 technical leaders run with the research firm Material.

**Adoption.** Coding led all uses. Nearly 90% of organizations used AI to assist with development, and 86% deployed agents for production code.

**Where time was saved.** Organizations reported savings throughout the development lifecycle, and the four stages scored within one point of each other:

- Planning and ideation: 58%
- Code generation: 59%
- Documentation: 59%
- Code review and testing: 59%

**A company example.** Anthropic cites Doctolib, a healthcare company, which rolled out Anthropic's Claude Code tool across its entire engineering team. According to the article, Doctolib replaced legacy testing infrastructure in hours instead of weeks and shipped features 40% faster.

**Anthropic's position.** The company argued that leaders in 2026 face the question of how to scale agents strategically, since whether to adopt them is no longer the issue. In its view the transition needs purpose-built infrastructure of three kinds: models optimized for coding and enterprise workflows, frameworks like the Agent SDK, and tools like Claude Code that help teams get from prototype to production faster. This is Anthropic's argument, separate from the survey percentages above.